# Troubleshooting a customer-facing AI automation

These entries apply the 4D Framework (Delegation, Description, Discernment and Diligence) as Claude Academy's AI Fluency for Small Businesses course teaches it.

**The automation looked complete on paper but stumbles on actual customer messages.**
Written descriptions leave gaps, and real-world testing is what reveals them. Practice Discernment by running real examples through the automation, and do it iteratively instead of as a single check.

**Replies arrive in the wrong tone or stray beyond what the business intended.**
Reread the instructions that the automation was given. The course calls for Product, Process and Performance Descriptions to guide an AI-powered workflow. A rich Description spells out what the system produces, the logic it follows step by step, and the tone, boundaries and behavior rules it keeps to. Fill in whichever of these is missing or vague.

**The automation tried to resolve an angry customer's complaint.**
That task was delegated to the wrong party. The course reserves a category named "Human should handle" for high-stakes decisions, emotionally sensitive situations and complex judgment. Resolving a complaint belongs there, as do negotiating a contract and handling a service failure.

**A flawed answer reached a customer, who did not know AI was involved and could not reach a person.**
Three Diligence practices are absent here. Review outputs before customers see them, be honest about the role AI plays, and give customers a clear path to a human.